A commercial counsel reviewing a hosting contract never told Claude the sequence of the amendments she uploaded. Before relying on the history, she wants to know whether any placement was a guess.

The amendment-history skill in the commercial-legal plugin of Anthropic's claude-for-legal repository addresses this with a confidence note. When the document order was inferred rather than confirmed by the user, Claude is told to put a note at the top of the output, but only where the order is uncertain. The note names the specific document in doubt:

> "Order inferred from document titles — one item I was less certain about: [specific document]. Confirm if this affects your review."

If one addendum was hard to place, she learns which file it is and can confirm its position when it matters to her review.